**People tell me the payloads are identical to the Claude API, so anything that fits there fits on Claude Models on Google Cloud (Anthropic managed). True?**

The first half is right, and the second has an exception. The request body, the response, streaming, and the `anthropic-version` and `anthropic-beta` headers all work the same as on the Claude API, so code that builds or parses them needs no rewrite.

Size is where the two part ways. Messages requests and Token Counting requests have a lower request size limit on Claude Models on Google Cloud (Anthropic managed) than on the Claude API. A large request that the Claude API accepts can exceed it, so check your biggest payloads against the request size limits in the API overview before moving them.